The `jwks` field of a Claude API federation issuer (beta) decides how the issuer's signing keys are obtained for signature verification. JWKS stands for JSON Web Key Set. Its `type` selects one of three shapes: `discovery` resolves keys through the issuer's OIDC discovery document, `explicit_url` fetches them from a fixed JWKS URL, and `inline` provides a static key set. Omitting `jwks` in `POST /v1/organizations/federation_issuers` gives OIDC discovery.

```json
{
  "issuer_url": "https://token.actions.githubusercontent.com",
  "name": "github-actions",
  "jwks": { "type": "discovery" }
}
```